Before launch, Dmitri spent an afternoon searching his server code for somewhere to list the help-center and pricing sites that his app should open without asking users first. His design-review tool shows an interactive panel in Claude, an MCP App, and he is about to submit the connector to the Connectors Directory.

The list lives in the directory listing. A directory connector declares the destinations that skip Claude's **Open external link** confirmation modal in the **Allowed link URIs** field, which the developer fills in when submitting the listing or updating it later. Dmitri enters one HTTPS origin or custom URI scheme per destination:

```text
https://example.com
https://docs.example.com
```

His `ui/open-link` requests to those destinations can then open immediately, provided each follows a real user gesture such as a click.